A developer debugging a document-summarizing tool wants to read what was sent to the model and what came back. The traces arrive in the monitoring platform, but none of them holds any prompt or reply text, even though the export is configured to include it.

With OpenTelemetry on the Claude API, spans (records of model requests and tool uses) go to a *destination*, an OTLP endpoint registered with its credentials. **Full content** is the destination setting under which the developer expects prompts and responses. If a destination is set to **Full content** and its spans still have neither, the organization might have a HIPAA or FERPA data-handling restriction with Anthropic.

The next step is to find out whether the organization has such a restriction. For HIPAA organizations, metadata can be exported.